# Code review: secrets and allowlist coverage in a Claude Code `managed-mcp.json`

An administrator submitted this `managed-mcp.json`, the system-level file that gives Claude Code a fixed set of MCP servers under exclusive control:

```json
{
  "mcpServers": {
    "company-internal": {
      "type": "stdio",
      "command": "/usr/local/bin/company-mcp-server",
      "env": {
        "COMPANY_API_URL": "https://internal.example.com",
        "COMPANY_API_KEY": "abc123-shared-key"
      }
    }
  }
}
```

**Comment 1: remove the literal key.** Every account on the machine can read this file, so API keys and other credentials don't belong in an `env` block. Replace the value with `${VAR}` expansion, which reads the secret from each user's own environment:

```json
"COMPANY_API_KEY": "${COMPANY_API_KEY}"
```

Two other routes exist: OAuth or per-user headers, where each person authenticates as themselves, and `headersHelper`, which generates credentials when the connection is made.

**Comment 2: no allowlist entry is needed for this server.** A server in the file requires an `allowedMcpServers` entry only when it uses `${VAR}` expansion somewhere outside `env`. After the fix, the expansion sits inside `env` alone.

**Comment 3: omission from the allowlist is not a block.** The author planned to withhold the server from some users by leaving it out of `allowedMcpServers`. The supported way to stop a server in this file from loading is a matching `deniedMcpServers` entry, in managed or user settings.

**Comment 4: check versions before merging.** If users are on v2.1.304 or earlier, list the file's servers that the allowlist blocks today. Such servers load with no notice from v2.1.259 when they use no `${VAR}` expansion, and from v2.1.305 when expansion appears only in `env`, as it does here. Before the upgrade, put them in `deniedMcpServers` in managed settings, or ship a separate `managed-mcp.json` to each user group.